When an application needs source references that are certain to point at real locations in the supplied documents, asking Claude in a prompt to cite sources is the less reliable route. Valid pointers are guaranteed by the Claude API's citations feature. There the API itself does the parsing into set response formats and pulls out the quoted passage directly, returning it as `cited_text`.